**`getSipDialingWithPasscode` and `userPACs`**

`getSipDialingWithPasscode` gets a meeting's SIP URI with passcode in the Zoom Meetings API. Although its name starts with "get", the request method is `POST`. `userPACs` lists a user's PAC accounts with a `GET`, and it is the only operation under the PAC tag. Both appear in the Zoom plugin's Meetings inventory in anthropics/knowledge-work-plugins.

```
POST /meetings/{meetingId}/sip_dialing   getSipDialingWithPasscode
GET  /users/{userId}/pac                 userPACs
```